# Comparison: end-customer ZDR on the two Claude offerings on Google Cloud

Claude Models on Google Cloud comes in an Anthropic managed form and a Google managed form. A company offering zero data retention (ZDR) to its end customers, the customers whose requests it runs, meets different boundaries in each.

| | Anthropic managed | Google managed |
| --- | --- | --- |
| Reach of ZDR | A workspace | Can be a whole Google Cloud project |
| Platforms with a similar reach | Claude Platform, Claude Platform on AWS | Amazon Bedrock (whole AWS account), Microsoft Foundry (can be a whole subscription) |
| Point to note when getting or accepting terms | Open the Verification Portal from the Claude Console | Accepting can give ZDR to an entire linked project |

For the Google managed form, Anthropic's guidance "Keep ZDR off a Google Cloud project" addresses that last effect. The Claude Console route in the other column also applies to organizations on Claude Platform on AWS.

Several rules hold for both forms:

- **Finding the terms.** They appear in the Verification Portal under **Platform Zero Data Retention terms** (https://portal.anthropic.com/programs/platform-terms). If they're absent, the Anthropic account team can say whether the company can offer ZDR, which terms apply and how to accept. A company with no account team asks at https://claude.com/contact-sales.
- **Contacting Anthropic first.** Both are cloud platforms, so the account team hears from the company before acceptance, as access might need setting up. ZDR isn't assumed to be on until that team confirms it.
- **Legacy ZDR.** A company that has it should read about separating eligible traffic before accepting. Acceptance in the portal turns on ZDR access to the covered models across every workspace without 30-day retention in the organizations serving end customers.